Hana is sketching a database table to store Claude Enterprise settings for a yacht charter group. Her draft guesses each value's format from the setting's name, with a long list of hand-written rules.

The guessing is unnecessary. The Compliance API's effective organization settings endpoint, `GET /v1/compliance/organizations/{org_uuid}/settings`, returns an object whose top-level `type` is `effective_organization_settings`. Its `settings` array holds rows, and every row has three fields: `name`, `type`, and `value`. The row's `type` announces the shape of `value` and is one of five strings: `boolean`, `integer`, `string_list`, `provisioning_mode`, or `data_retention`.

```json
{
  "name": "content_redaction_enabled",
  "type": "boolean",
  "value": true
}
```

Hana stores all three fields and writes one parser per row type, chosen by reading `type` first. She avoids a fixed column per setting, because which rows appear varies by organization.